**Cutting off runtime that accrues after a stop**

Runtime can keep adding up although the agent's turn has already stopped. With async tools in Claude Managed Agents (beta), the agent runs its tool calls inside scripts, and after most stops those scripts stay open. No time limit applies to them, and the thread counts as `running` for as long as they work. The control that ends them is interrupting the agent. Expect a side effect: every open call of those scripts gets closed by the server, even one that still needs a confirmation or a result from you.